**How to spell ApiKey, IPAddress, Id and GitLab in the C# SDK**

`ApiKey` and `AwsClient` treat their initialisms like ordinary words, while `IPAddress` does not, because a two-letter initialism is the exception. `GitLab` retains its capitals as a product name that is no initialism. Hand-written code spells `Id` and `Ids` that way even where generated code has `ID`. These PascalCase and camelCase conventions cover new hand-written public names, parameters and options. Exempt are names that override or implement an existing one, and the same option on another client. Reviewers flag breaches as Important under `REVIEW.md` in anthropics/anthropic-sdk-csharp, the Anthropic SDK for C#.